**I'm adding an MCP server to Claude Code with OAuth credentials I set up ahead of time, and I'm tired of typing `--callback-port` each time. Can the port live somewhere else?**

Yes. Put it in the `MCP_OAUTH_CALLBACK_PORT` environment variable. It gives Claude Code a fixed port for the OAuth redirect callback, and it serves as an alternative to passing the `--callback-port` flag when you add an MCP server that uses pre-configured credentials.

Exported in your shell, the value lasts for that terminal session. Placed under the `env` key of a settings file such as `~/.claude/settings.json`, it applies every time `claude` runs. The port number below is only an example:

```json
{
  "env": {
    "MCP_OAUTH_CALLBACK_PORT": "8080"
  }
}
```